`CLAUDE_CODE_MAX_CONCURRENT_SUBAGENTS` is one of the deterministic caps on subagents (helper agents) for harnesses built on Claude Code or the Claude Agent SDK. Together with the environment variable `CLAUDE_CODE_MAX_SUBAGENT_SPAWN_DEPTH` and the SDK option `max_budget_usd` (`maxBudgetUsd` in TypeScript), it lets a harness cap subagent depth, concurrency and spend. Older versions of Claude Code do not have these caps, so update Claude Code and any pinned SDK before pointing the harness at Claude Opus 5.